A warehouse operations lead named Dmitri is moving inventory to a new site over six weeks. Each morning he pastes the same background into a fresh request to Claude, and none of his colleagues can influence what it does.

What he needs is Claude Tag with its features used in combination. In Claude Tag, Claude works in the team's channels. Connections show it the team's tools and available information, memory and channel instructions hold the corrections that teach it how the team thinks, untagged replies teach it when to act on its own initiative, and routines teach it when to start work unasked.

The combined effect has three parts. Claude gains the team's context, Dmitri's colleagues can shape its work, and Claude keeps working toward a goal for weeks, not only for one request. That last part suits a relocation that spans a month and a half.